**Q: No notifications are reaching my phone from Claude Code Remote Control, and `/config` says "No mobile registered". The Claude app is installed already. Should I reinstall it?**

Start with something simpler: open the Claude app on your phone so it can refresh its push token. That is the fix for the **No mobile registered** warning in Claude Code's `/config`. The warning clears the next time Remote Control connects, so it may still show right after you open the app. Remote Control is the feature that links your local Claude Code session to the Claude mobile app, and pushes are sent while it's active. The app also has to be signed in with the same account and organization you use for Claude Code in the terminal.